**Writing a fixture for the happy path of Sign in with Claude. What URL should my fake browser hit, and what are the rules for the code in it?**

After the user approves your app, `auth.claude.com` sends the browser to your redirect URI with three query parameters:

```text
https://app.example.com/claude/callback?code=AUTH_CODE&iss=https%3A%2F%2Fidentity.anthropic.com%2Fusers&state=RANDOM_STATE
```

`code` is the one-time authorization code, `iss` is the URL-encoded issuer, and `state` is the random value that your back end created when the sign-in began. A real code can be redeemed once, and it expires after 5 minutes. Your handler should therefore send it to the token endpoint immediately after the callback checks pass. The service is in beta, so these parameters can change and the fixture may need updating.